A team lead wants to try an app-building agent, but his team uses a different frontend build tool and database from the ones in the sample, and he wonders what would need changing. In Anthropic's archived riv2025-long-horizon-coding-agent-demo repository, CLAUDE.md has Claude Code suggest a default stack for new projects: React + Vite + Tailwind for the frontend, and Lambda + DynamoDB + CDK for the backend. Any other choice is accepted, and Claude Code is told to note which CI/CD workflows or IAM policies may need adjustment.

Three cases are spelled out. A frontend that does not use Vite requires updating the build step in `deploy-preview.yml`. A backend that does not use Lambda needs a new deploy workflow, because the existing `deploy-infrastructure.yml` assumes CDK + Lambda. A database other than DynamoDB may need VPC config in the CDK stack.